**Q: I assumed the finalize agent in Clinical Trial Forecast could look up a paper online if a citation seemed thin. Is that right?**

No. The `sim_finalize.md` prompt of the Clinical Trial Forecast skill (anthropics/life-sciences on GitHub) gives Claude no network and no access outside its sandboxed working directory. That directory holds the accepted simulation: `simulate.py`, `params.json`, `results.json`, `sim_report.md`, `run_log.txt`, `brief.md` and `figures/`. The tools listed for the step are Bash (python3 with numpy, scipy, pandas and matplotlib), Read, Write, Edit, Glob and Grep. Claude works from those files with those tools, and fetching an outside document is not possible in this step.